**Anthropic's legal industry guide calls this an "inflection point" for lawyers. That's because clients are pushing fees down, right?**

Fee pressure is not among the reasons given for that phrase. In "Claude for the legal industry," Anthropic states that "The legal profession is at an inflection point" and explains that the work is getting more demanding. The guide names three pressures: matters are more complex, clients expect faster turnaround, and hiring is harder than it used to be. Clients do figure in Anthropic's account, but the demand attributed to them concerns speed of delivery. The other two pressures concern the difficulty of the matters themselves and the difficulty of recruiting people.